**Submitting a list of Claude requests and getting a batch ID**

After a list of Messages requests has been prepared, one call hands the whole list to Anthropic's Message Batches API for asynchronous processing. The reply describes the batch: an `id` (the example run printed `msgbatch_01GgqTz9XzriGNHzTSGZsJJ8`), a `processing_status` and a `created_at` timestamp. For this step, the Claude Cookbook's October 8, 2024 Python tutorial passes the list as `requests` to `client.beta.messages.batches.create`, a method in the SDK's `beta` namespace.

```python
import anthropic

client = anthropic.Anthropic()
batch_requests = [{
    "custom_id": "question-0",
    "params": {
        "model": "claude-sonnet-5-5",
        "max_tokens": 1024,
        "messages": [{"role": "user", "content": "What is a pick and roll in basketball?"}],
    },
}]
response = client.beta.messages.batches.create(requests=batch_requests)
print(response.id, response.processing_status, response.created_at)
```